**Q: My app sends Claude a huge document and the first words take ages to show up. Can I do anything during the seconds when the user is still writing their question?**

Yes. Speculative prompt caching, a pattern from the Claude Cookbook (published May 15, 2025), uses exactly that window. Time-to-first-token (TTFT) is the delay between sending a request to the Claude API and receiving the first piece of the reply. The pattern shortens TTFT by warming the prompt cache, meaning the large context gets loaded into the cache before the question exists. Cache creation runs in parallel with the typing, so the user effectively never sees that time. Once the question is submitted, the API generates its response from the warm cache.